Before changing any settings, the owner of a plant-care advice app wants a quick way to tell whether the S3 bucket she already connected can take conversation records and case files too.

On Claude Platform, with Enterprise Frontier Safeguards (EFS, in beta) customer-owned storage, the names of the roles that give Anthropic access to the bucket answer this:

- Names starting with `anthropic-efs-<RoleDigest>-` mean the bucket can receive Transcripts and Safety Cases.
- Fixed names, for example `anthropic-efs-ingest`, mean it can't.

She looks in AWS and finds `anthropic-efs-ingest`, so this bucket is ruled out. To get Transcripts and Safety Cases into her own account, she changes to a new bucket and selects it under both storage settings for the workspace, **Safety Case and Transcript storage** and **Sealed Safety Data storage**.